**Q: Is User Profiles still beta-only in the Anthropic PHP SDK? I'd also like to be notified when something changes on a profile.**

User Profiles became generally available in the Anthropic PHP SDK in version 0.60.0 (2026-10-20). Related features followed in three releases:

- 0.61.0 (2026-10-20) added organization webhook endpoints and user profile enforcement events.
- 1.1.0 (2026-10-21) added enforcement status, enforcement actions and a filter to user profiles.
- 1.7.0 (2026-11-09) added the `user_profile.program_status_updated` webhook event, which is accepted on organization webhook endpoints.

For notifications, enforcement events need 0.61.0 or later, and the program status event needs 1.7.0 or later.